**Q: Our managed config has `chatTabEnabled` and `coworkTabEnabled` set to `false`, yet people still see chats and tasks in Claude Desktop. Did we break something?**

Nothing is broken. Claude Desktop on third-party platforms (3P) ignores `chatTabEnabled`, `chatAdvancedFileAnalysisEnabled`, and `coworkTabEnabled` whenever your configuration sets `desktopHome`, whether the value is `standard` or `off`. It ignores the same three keys while Unified Claude, the single Claude tab for quick chats and longer agentic tasks, is on by default, as it is in current versions. To turn the Claude tab off, set `desktopHome` to `off`.

The rest of your configuration keeps working alongside Unified Claude. That includes `isClaudeCodeForDesktopEnabled`, which still controls Code, the part of the app that stays separate from the Claude tab.